**Q: How do I put together a lead list with the Enginy plugin for Claude, and do I have to import new contacts to do it?**

Use the `build-targeted-lead-list` skill. An import is only one of its two routes. The Enginy plugin's Claude marketplace listing says the skill finds prospects by role, industry, location or buying signal. The first route is to search existing records. The second uses AI Finder, the feature that the listing names for producing prospect matches: the skill previews the AI Finder matches and the estimated credits before a list is imported. That preview lets you see both who would be on the list and roughly what it would cost in credits ahead of the import.